Dariel builds a freight-routing assistant whose route calculation can run for several minutes. He wants to know whether Claude's side of the exchange holds the line open until the calculation finishes.

It does not. In the Claude Messages API, the wait tool (`WaitTool20261101`) is what the model calls when it has nothing to do until a running tool call has a result, but the API itself does not wait. Timing the next request is Dariel's job. After a `wait` call, his code sends the next request when one of these things happens: a result is ready, any `timeout_seconds` in the `wait` call's input has passed, or his own `max_wait_seconds` has passed.

Dariel also declares the wait tool from the first request of the conversation, so that `tools` does not change midway.